Voice recordings from Claude's voice mode are not kept by Anthropic by default. Your speech is converted to text, the recording is deleted, and the transcript goes into your chat history just like a typed chat. On Free, Pro, Max and Ultra plans, you can choose to share your recordings to help improve voice mode and dictation, the feature that turns speech into typed prompts.